After Claude asks a parcel-tracking service for a shipment's status, the Java backend holds the answer as an object, and the developer has been gluing JSON strings together to send it back. In the Anthropic Java SDK's beta Messages API, `BetaToolResultBlockParam.Builder.contentAsJson(Object)` accepts the result object directly. A tool result is the block that carries your function's output to Claude. Set `toolUseId` to the `id()` of the `BetaToolUseBlock`, the tool call being answered, then wrap the built value with `BetaContentBlockParam.ofToolResult`.

```java
BetaContentBlockParam toolResult = BetaContentBlockParam.ofToolResult(
    BetaToolResultBlockParam.builder()
        .toolUseId(toolUseBlock.id())
        .contentAsJson(result)
        .build());
```

In this snippet, `result` is the object your tool returned, such as a small class with public fields. These types come from `com.anthropic.models.beta.messages`. Collect one such block per tool call into a list and send the list using `addUserMessageOfContentBlockParams`.